An aggressive risk posture sits badly with a rule that "every redline needs GC approval", and a purchasing-side playbook position conflicts with a team oriented to the sales side. When a requested edit would create a contradiction of this kind in a commercial contracts practice profile, Claude is supposed to point out the tension and ask which of the two the user wants. That instruction is the "Flag internal inconsistency" guardrail of the `/commercial-legal:customize` skill in Anthropic's claude-for-legal repository.